The `params` key of a Message Batch request entry in the Claude API PHP SDK holds the parameters of the message to create, with names written in camelCase, such as `maxTokens`. Next to it sits the `customID` key, the caller's identifier for that request. One complete entry, as passed inside `requests:` to `$client->messages->batches->create()`, looks like this:

```php
['customID' => 'req-1', 'params' => ['model' => 'claude-opus-5-6', 'maxTokens' => 1024, 'messages' => [...]]]
```

Here `model`, `maxTokens` and `messages` are nested inside `params`, while `customID` stays at the top level of the entry.